A founder built scheduling software for dentists, and after months of work few of them stay. He reads the numbers as proof that he failed.

Anthropic's Founder's Playbook says that results which don't confirm the original direction are not failure but the system working, because the MVP (minimum viable product) stage is designed to surface this before a founder over-invests in the wrong answer. It suggests using Claude to work through the data in two directions. One is exploring alternative customer segments, since the right audience is often already in the data, just underweighted. The other is adjusting the value proposition through onboarding, messaging or core feature emphasis, which can potentially fix the problem without changing what was built. The guide also tells him to stay open to the possibility that a more fundamental change is required.